An agricultural co-op's advisory chatbot began with a handful of knowledge packages for Claude. Soil, seed, spraying, storage and machinery topics were added over time, all loaded at once. Each passes its own tests, yet the bot now sometimes picks the wrong package or overlooks the obvious one.

The packages are Agent Skills. Every loaded Skill places its metadata, meaning its name and description, in the system prompt, where it competes for attention with the rest. With too many active, Claude might fail to select the right Skill or miss relevant ones entirely.

The general guideline is to limit how many Skills load simultaneously, and measurement locates the limit. The co-op should run its evaluation suite as each Skill is added, track recall accuracy (how reliably the right Skill gets chosen), and stop adding when performance degrades.